**Q: Which events in the Claude Compliance API show API key changes? I'd like to see when an admin key gets switched off, too.**

The activity feed at `GET /v1/compliance/activities` has these types for keys:

- `api_key_created`: a new API key was created.
- `admin_api_key_created`: an admin API key was created.
- `admin_api_key_deleted`: an admin API key was deleted.
- `admin_api_key_updated`: an admin API key was renamed, activated or deactivated.

Switching off an admin key is a deactivation, so it shows up as `admin_api_key_updated`, the same type used for a rename or an activation. Removing the admin key entirely is recorded as `admin_api_key_deleted`. You can pass any of these names in the `activity_types[]` query parameter to filter the feed.